**Resource and Scope fields when connecting an authorization server**

*New to this. The Claude Tag form for an authorization server has Resource and Scope boxes. Do I have to fill them in, and what goes there?*

Both are optional when you connect an authorization server for Claude Tag federated agent access.

If you use **Resource**, enter an absolute URI with no fragment and no spaces, at most 256 characters long. An address like `https://api.example.com` fits, while one ending in `#section` doesn't.

For **Scope**, enter scope words separated by spaces, such as `reports.read reports.write`. Quotes and backslashes aren't allowed, and the whole value can be at most 256 characters in total.

These limits describe current behavior and may change.